**Keeping a service out of Slack channels altogether**

Admins who want a given service never to be reachable from Slack channels through members' own claude.ai accounts won't find an organization-wide toggle in Claude Tag that disables this. Claude's use of these personal connectors in channels has no such control. The way to exclude the service is to act on that service's connector directly, which is done in the organization's connector settings.